**Effect of Archive Environment on sessions (Claude API, beta)**

Archive Environment, the beta Claude API endpoint at `POST /v1/environments/{environment_id}/archive`, has one consequence to check before calling it: an archived environment cannot be used to create new sessions. An environment is the cloud or self-hosted resource represented by a `BetaEnvironment` object. If an application still creates sessions with a given environment ID, archiving that ID takes it out of use for that purpose.